# Design note: a preferences panel for an agent built on the TypeScript Agent SDK

The panel has three controls, each backed by methods on the SDK's `Query` object. This note records what each control changes and when.

**Output style.** The control calls `updateSettings()` with the `"localSettings"` source and the `outputStyle` key. The value is merged into `.claude/settings.local.json`, the project's local settings file, and the session uses the new style from its next request.

**Effort level.** Saving `effortLevel` with `updateSettings()` (the `"userSettings"` source, TypeScript SDK v0.3.277 or later) doesn't alter the session in progress. The control therefore also calls `applyFlagSettings()`, which requires streaming input mode, to change the live level.

Both saves need error handling. `updateSettings()` rejects if the session runs over a remote transport, if `settingSources` leaves out the named source, or if the request includes any key besides the one that source allows. The panel offers no "remove saved value" button, because the method can't delete a key.

**MCP server switches.** Each switch calls `toggleMcpServer()`. Turning a server off disconnects it and removes its tools, with two version floors:

* Claude Code v2.1.285 or later to remove the tools of a stdio, SSE, or HTTP server added mid-session with `setMcpServers()`.
* Claude Code v2.1.286 or later to disconnect an in-process `createSdkMcpServer()` server and remove its tools, whether it arrived through `mcpServers` or `setMcpServers()`.

The switch labels differ by server type. For stdio, SSE, and HTTP servers, the label says that Claude Code saves the choice for the project. For in-process servers, it warns that on v2.1.286 or later any running tool calls fail at once: Claude receives an error result for each without waiting for the handler.